**Is it safe to save the channel ID from a failed Claude Tag setup response to my database?**

That depends on the error code. A channel setup error from the Claude Tag API, a beta limited to Claude Enterprise organizations, puts the new channel's ID in `error.details.slack_channel_id`, with a value such as `slch_011CZkZmRt4vNq8sHbYw2KdX`.

After `slack_channel_set_up_settings_refused` (`400`) or `slack_channel_set_up_environment_not_found` (`404`), the channel stays set up, and the ID identifies it. After `slack_channel_set_up_settings_conflict` (`409`), don't rely on the ID. Another change overlapped your request, and that change might have removed or replaced the channel. In that case, send the setup request again if you still need it.